A freelance consultant has picked a model for each of her agents and wonders whether that also settles how much thinking each one does. In Shahboz Ibragimov's Nakama fleet on Claude Managed Agents, these are two separate settings. Ibragimov, a business development representative on Anthropic's Japan team, wrote on October 16, 2026 that he sets each agent's effort level, which is how long the model thinks before it answers, separately from its model. He raises it only where the reasoning is hard. His example is Henji, the agent that drafts replies to customer emails: it ran on Sonnet, the smaller model, with its effort raised. He counts running every job at the highest effort level on the biggest model among the common mistakes with scheduled agents.